**Is there any downside to telling Claude to think less?**

*Thinking adds latency, so I want to ask for direct answers everywhere. Free speedup, right?*

It has a cost. With adaptive thinking, Claude judges for each request whether reasoning would improve the answer. If you ask for less thinking, answer quality can fall on the tasks that needed that reasoning. One model-specific case: on Claude Sonnet 5.6, requesting a direct answer can lead to mistakes in multistep calculations.

If only some of your requests are routine, steer those turns individually by ending the user message with `Answer directly without deliberating.` Before releasing any reduction, run identical requests with and without it, and compare answer quality alongside latency.